**Owner account possibly hijacked: which MCP tunnels do we inspect, and in what order?**

*Claude Enterprise org. An Owner's login may be compromised. Do I start with the tunnels?*

No, start with the account. Secure the Owner's account first, and only then check the tunnels. The check covers each active MCP tunnel in the organization: the engineer who runs the stack lists the certificate authorities that should be on the tunnel, and an Owner compares the list with the tunnel's **Certificates** and reviews its tokens. If the Owner's account is the only thing that could be compromised, archive just the tunnels that turn out to have an unknown certificate or token. When none has one, the Owner stops there and tells the engineer.